**Owner and Primary Owner: seat purchasing on Claude Enterprise**

Owner and Primary Owner are the only built-in roles on a Claude Enterprise plan that can purchase seats and access Organization settings > Organization and access. Other built-in roles, Admin among them, can do neither. A second route to purchasing exists through custom roles: an organization member whose custom role has the Billing permission set to "Can manage" can also purchase seats.